A developer who tuned a Messages API advisor tool (type `advisor_20260301`, beta) with `max_uses`, `max_tokens` or caching options has to leave those settings behind when porting the work to Claude Managed Agents. The session's primary thread can still consult a guiding model mid-turn, but none of the three options exists on that side. The Managed Agents configuration that lacks them is the `advisor` setting, `{"type": "enabled", "model": ...}`, in the agent's `multiagent` block.